**Found `aiplatform.eu.rep.googleapis.com` in an old script that calls Claude, with a URL ending in `:rawPredict`. What is this talking to?**

It is calling Claude Models on Google Cloud (Google managed), the offering that Google operates on its Agent Platform. Requests to that offering go to one of these Agent Platform hosts:

```
aiplatform.googleapis.com
aiplatform.us.rep.googleapis.com
aiplatform.eu.rep.googleapis.com
{region}-aiplatform.googleapis.com
```

The path confirms it. It contains `.../publishers/anthropic/models/{model}` and ends in either `:rawPredict`, as in your script, or `:streamRawPredict`, the separate endpoint for streaming. Had the script used Claude Models on Google Cloud (Anthropic managed), you would see the host `claude.googleapis.com` instead.